**Does the research-agent `/summarize` command drop the individual notes and keep only the top highlights?**

It does not drop them. In the research-agent demo from Anthropic's anthropics/claude-agent-sdk-demos repository, the `/summarize` slash command has a third part, Detailed Findings by Topic, that goes through every research note. The notes are the files in `files/research_notes/`, where the demo's Researcher subagents save what they found on the web. For each note, Claude is told to give three things: the topic or subtopic covered, the main findings, and the key sources used. The highlights have their own place in the Key Insights part, which is limited to the top 5-7 findings, while Detailed Findings by Topic accounts for each note in turn.